**Getting motion and interactivity after a migration**

Should the chart animate? Should users be able to filter or click it? When the answer is yes and the prompt, first written for an older Claude generation, now targets a current model such as a Claude 4.6 or later model or Claude Haiku 4.5, write those wishes into the instruction instead of leaving them implied. Animations and interactive elements are things to ask for outright whenever you want them. The migration practice behind this is to request specific features explicitly.